# Comparison: matching MCP servers by name or by command in Claude Code

Claude Code policies can identify an MCP server by its name or by the command that starts it, and the two approaches restrict different things.

## By name

This `managed-settings.json` permits only the server called `github` and makes the managed allowlist the sole one in force:

```json
{
  "allowManagedMcpServersOnly": true,
  "allowedMcpServers": [
    { "serverName": "github" }
  ]
}
```

Nothing stops users from adding further servers, but a server loads only if it matches the managed allowlist.

Another managed setting, `allowedMcpConfigFlagServers` (v2.1.359 or later), works purely by name. It lets an app such as Xcode pass servers with `--mcp-config` while `disableSideloadFlags` is on. Because Claude Code looks at nothing except the name there, any server that a user gives a listed name can be loaded with `--mcp-config`.

## By command

A `serverCommand` entry in `allowedMcpServers` pins what actually runs. This `settings.json` admits only the stdio server launched by the given `npx` invocation:

```json
{
  "allowedMcpServers": [
    { "serverCommand": ["npx", "-y", "@modelcontextprotocol/server-filesystem"] }
  ]
}
```

After the first such entry appears, all stdio servers must match a `serverCommand` entry. The first `serverUrl` entry has the same effect on remote servers.

## Closing the name gap

An organization that uses `allowedMcpConfigFlagServers` and wants to limit which servers can run should list those servers' commands or URLs in a managed allowlist.